`.add_tool(toolset)` attaches a finished agent toolset to `AgentCreateParams` for Claude Managed Agents (beta) in Rust. The toolset pairs a default with per-tool settings: `.default_config(...)` sets the `auto` permission policy, under which a call can pause for approval, and two `.add_config(...)` calls disable web fetch and web search.

```rust
let toolset = BetaManagedAgentsAgentToolset20260401Params::new()
    .default_config(
        BetaManagedAgentsAgentToolsetDefaultConfigParams::new()
            .permission_policy(BetaManagedAgentsPermissionPolicy::auto()),
    )
    .add_config(BetaManagedAgentsWebFetchToolConfigParams::new().enabled(false))
    .add_config(BetaManagedAgentsWebSearchToolConfigParams::new().enabled(false));
let params = AgentCreateParams::builder()
    .name("Coding Assistant")
    .model("claude-opus-5-6")
    .build()
    .add_tool(toolset);
```